**We gave our Claude API telemetry destination a confusing label. Can I rename it, or remove the label altogether?**

Both are possible with the `display_name` body parameter of `POST /v1/organizations/telemetry_destinations/{destination_id}`, the endpoint that updates an OpenTelemetry destination. `display_name` is the destination's human-readable name. A new one must be 1 to 255 characters long:

```json
{ "display_name": "Production traces" }
```

To remove the name, send `null`:

```json
{ "display_name": null }
```

An empty string is below the one-character minimum, so `null` is the way to clear it. The fields you leave out of either request keep their stored values.